**Deciding what to delegate**

One task to hand to AI today and one to watch more closely: that pair of choices is the goal once you have tried Claude or a different AI assistant on a subject you can verify. Base the choices on your own observations. Look at the limitation that surfaced during testing and consider honestly whether it would have slipped past you in a field you didn't know. This is the reflection part that closes the testing exercise.